The backend of a recipe-planning app is a Java project built with Gradle. Its developer pastes in a first call to Claude, and the compiler reports that nothing under `com.anthropic` can be found.

The project is missing the Anthropic Java SDK, the library that lets Java code call the Claude API. With Gradle, one dependency line installs it:

```kotlin
implementation("com.anthropic:anthropic-java:3.27.0")
```

The coordinate has three parts separated by colons: the group `com.anthropic`, the artifact `anthropic-java`, and the version `3.27.0`. That artifact provides `AnthropicOkHttpClient`, the class the recipe app uses to create its client, for example with `AnthropicOkHttpClient.fromEnv()`. The library needs Java 8 or later, so the developer should confirm that the project meets that minimum.